An engineer on a support team wants her reply tool to show a form with the thread's addresses already typed in. Her workaround so far has been listing the addresses in the prompt text for agents to copy.

Model Context Protocol (MCP) elicitation, which lets a tool request information on demand, handles this directly. Following SEP-1034 (created 2025-07-22, Final), she sends an `elicitation/create` request and sets `default` on each property of `requestedSchema` that should be pre-filled. In TypeScript:

```typescript
const response = await client.request("elicitation/create", {
  message: "Configure email reply",
  requestedSchema: {
    type: "object",
    properties: {
      recipients: {
        type: "string",
        title: "Recipients",
        default: "alice@company.com, bob@company.com"
      },
      cc: {
        type: "string",
        title: "CC",
        default: "john@company.com"
      }
    }
  }
});
```

Clients that support defaults SHOULD pre-populate the fields, and clients without that support MAY ignore them. Later protocol changes appear in the current MCP specification, not in SEP-1034.